# Filling in a CA inventory for a mixed Helm and Docker Compose tunnel

Before an Owner (Owner or Primary Owner) revokes a certificate authority (CA) on a Claude Enterprise MCP tunnel, someone lists the CAs in use. This sample inventory uses letters for fingerprints and assumes release 3.0.0 or later for a research preview tunnel.

| Install | Where the fingerprint was printed | Result |
|---|---|---|
| Running Helm install | Its own name and cluster context | P |
| Stopped Helm install, same cluster | Its own name and cluster context | P |
| Docker Compose first host | Its own deployment directory | Q |
| Docker Compose added host | Uses the first host's CA | Q |

Stopped installs and installs that share a cluster or host each get a row.

The command's output can miss a CA that a proxy uses, so three questions follow:

1. Did a replacement fail or stay unfinished, or was a CA lost, while a proxy (an added host's too) might still serve the old server certificate? Add the old fingerprint from your records.
2. Did an install that ever connected print nothing, or a fingerprint missing from **Certificates**? Add the recorded old fingerprint.
3. Did you return to the old CA while a proxy, including an added host's, might still serve a certificate from the new one? Add the new fingerprint, or first finish the return on each host.

If a case applies and no record exists, revoke nothing and contact your Anthropic account team.

Last, the Owner compares the list with non-revoked entries under **Certificates** and revokes only an unlisted CA, provided that no replacement is under way and each install that needs a tool call test passes it on the CA that stays.